An online furniture shop has just started asking Claude for product listings in a fixed JSON shape. Its Python response handler predates that change: it has branches for a few known outcomes and a catch-all that treats everything else as a finished answer.

That catch-all is now a gap. On the Claude Messages API, `stop_reason` reports why generation ended, and models later than Claude 5.5 can return `schema_enforcement_failed` in the rare case where output from structured outputs or strict tool use doesn't match the schema. A default branch that accepts any unlisted value would pass such a response along as complete. Applications using either feature need an explicit case that discards the response and runs none of its tool calls. In this shortened handler, `handle_truncation` is the shop's own function:

```python
def handle_response(response):
    match response.stop_reason:
        case "schema_enforcement_failed":
            return None  # discard
        case "max_tokens":
            return handle_truncation(response)
        case _:
            return next(
                (block.text for block in response.content if block.type == "text"),
                "",
            )
```